Task list nudges and file-changed notes are two kinds of system reminder, the context messages Claude Code adds to the conversation in Claude Agent SDK sessions. A task list nudge prompts Claude to update the task list after it has left the list untouched for several turns, and it appears only in a session that has the task-tracking tools. A file-changed note tells Claude that a file it edited earlier has since changed on disk.